**Q: In the guided Claude Code setup for GitHub Enterprise Server, will I need to copy the app's keys and secrets back into Claude by hand?**

No, the guided flow stores them for you. After you fill in the connection details, click **Continue to GitHub Enterprise**. Your browser goes to your GitHub Enterprise Server (GHES) instance, which shows an app manifest that is already filled in. Review that configuration, then click **Create GitHub App**. GHES sends you back to Claude, and the app credentials are saved automatically at that point. The Owner running this needs permission to create GitHub Apps on the instance, and the organization needs a Team or Enterprise plan.